Copying Anthropic's `MyBrowser` example into a podcast-directory submission tool, a developer searches the `anthropic` package for whatever supplies `backend` and finds nothing to import.

`MyBrowser` is an example driver for the browser toolset, a beta class in the Anthropic Python and TypeScript SDKs. A driver is the code that operates the browser for Claude. In the example, `backend` stands for the developer's own wrapper around a browser automation library such as Playwright, and it is handed to the constructor:

```python
class MyBrowser(BetaAbstractBrowserToolset20260801):
    def __init__(self, backend, **options):
        super().__init__(**options)
        self.backend = backend
```

Calls in the example such as `self.backend.goto(input.url, input.tab_id)` and `self.backend.tabs()` are therefore methods that the developer writes. The URL policy shown with `MyBrowser`, a check the SDK runs for `navigate`, is likewise only an example. Writing a driver is an advanced case; a provider's driver is the starting point when one fits.